One rule for each Anthropic service account is the scoping guideline for Workload Identity Federation with Idira Secure Workload Access (SWA). A federation rule matches a workload's SPIFFE ID and names, as its target, the service account that the workload acts as on the Claude API. To add a workload whose access differs from what existing workloads have, create two new resources: a rule and a service account. The practice is part of keeping every rule as narrow as possible, which limits the workloads that get access.